Rolling back should have been the easy part for a veterinary clinic's appointment agent. The previous release is deployed again, yet its log shows `sealed under a different encryption key`. The team rotated its encryption key a while ago and never gave those keys to the old server.

In self-hosted Claude Managed Agents, this message during a rollback or restore is fixed by giving the old server the keys from your encryption key rotation and then starting it again. Two variables carry the keys: `CMA_STORE__CREDENTIALS_ENCRYPTION_KEY` and `CMA_STORE__CREDENTIALS_ENCRYPTION_KEYS_RETIRING`.

Where you set them depends on how the server runs. On Kubernetes, they belong in the `cma-server-keys` Secret. On Docker Compose, they belong in the `.env` file of the old release, because the old server is the one that needs them.